**Briefing: what the `:admin` suffix changes in Zoom's classic `chat` and `chat_channel` scopes**

The file `skills/oauth/references/classic-scopes.md` in the Zoom plugin of Anthropic's knowledge-work-plugins GitHub repository reproduces Zoom's classic OAuth scopes (the permissions that an app requests) from developers.zoom.us/docs/integrations/oauth-scopes/. Among the families in its Chat category are `chat`, `chat_channel`, `chat_contact` and `chat_event`. Several scopes come in a plain form and an `:admin` form, and the admin form does not always list everything that the plain form does.

**`chat:read:admin`** ("View Chat Message Info") matches `chat:read` on shared spaces, their members and channels, custom emojis and a channel's pinned history messages. It lacks Get file info, which only `chat:read` lists.

**`chat:write:admin`** ("Manage Chat Message Info") handles custom emojis and shared space management: create, delete, update settings, add or remove members, promote or demote administrators and transfer ownership. Four APIs of `chat:write` are not on its list: Delete a chat file, Move shared space channels, List pinned history messages of channel, and Perform operations on the message of channel.

**`chat_channel:read:admin`** ("View all users' team chat channels") gains four APIs over `chat_channel:read` and loses one. The gains are List channel activity logs, List channel members (Groups), List account's public channels, and Get retention policy of a channel. The loss is List the members of a mention group.

**`chat_channel:write:admin`** ("View and manage all users' team chat channels") keeps the channel management APIs of `chat_channel:write` and only adds to them. The additions are getting and updating a channel's retention policy, List account's public channels, List the members of a mention group, Invite channel members (Groups), List channel members (Groups) and Remove a member (group).